# Decision guide: data residency for a new Claude API Workspace

The beta Create Workspace endpoint of the Claude API (`POST /v1/organizations/workspaces`) accepts an optional `data_residency` object with three fields. A "geo" here is a geographic setting. Work through these questions before sending the request.

**Are the defaults acceptable?** If so, omit the object. The Workspace is then created with `workspace_geo: "us"`, `allowed_inference_geos: "unrestricted"` and `default_inference_geo: "global"`.

**Which inference geos may the Workspace use?** `allowed_inference_geos` answers this in one of two shapes. The string `"unrestricted"`, which is also the default, allows all geos. A list names specific geos, chosen from `"global"` and `"us"`.

**What applies when an inference request names no geo?** That is `default_inference_geo`, which is `"global"` or `"us"` and defaults to `"global"`. When `allowed_inference_geos` is a list, the default has to be a member of that list. The membership rule does not apply when the allowed value is `"unrestricted"`.

**Where is workspace data stored?** `workspace_geo` sets the region for workspace data storage. It has one possible value, `"us"`, which is also its default, and it is immutable after creation.

| Goal | `allowed_inference_geos` | `default_inference_geo` |
|---|---|---|
| Allow everything, default to global | `"unrestricted"` | `"global"` |
| Allow everything, default to US | `"unrestricted"` | `"us"` |
| Permit US only | `["us"]` | `"us"` |
| Permit both by name | `["global", "us"]` | `"global"` or `"us"` |

The third row as a request body:

```json
{
  "name": "Analytics",
  "data_residency": {
    "workspace_geo": "us",
    "allowed_inference_geos": ["us"],
    "default_inference_geo": "us"
  }
}
```